**When Claude's access extends beyond the open Google file**

Access to every spreadsheet you can open, including reading, changing and deleting them and creating new ones, comes from a single grant: the Sheets permission for native Google charts, given by you or your admin and effective from Docs, Sheets, and Slides alike. Without it, the beta Claude for Google Workspace extension is designed to stay within the open file and whichever connectors you have switched on. Other kinds of Drive files cannot be opened, created, or copied by Claude, and exporting the file as a PDF or download is also unavailable.